Claude Managed Agents permission policies, which determine whether an agent, MCP or custom tool call can run, are offered on four platforms. These are the Claude API, Claude Platform on AWS, Claude Models on Google Cloud (Anthropic managed) and Amazon Bedrock. On each platform the status is beta and all models are covered. Amazon Bedrock uses different default policies for the agent toolset and MCP toolsets.